**Resuming requests in Resumable Messages: failures to retry**

A resuming request carries a resumption token to continue a turn in Resumable Messages, a Claude Platform beta. Send it again with the same token in any of these cases:

- It fails with a 429 error.
- It fails with a 5xx error, including a 529 with the code `resumption_token_check_unavailable`.
- Its stream delivers an `error` event.
- Its response never arrives.